# Cancelling a request in MCP

The Model Context Protocol (MCP) exchanges JSON-RPC messages. A request carries an `id` and expects a response, while a notification expects no response. In version 2026-07-28, a client that no longer wants the outcome of one of its requests says so with a notification whose method is `notifications/cancelled`. The schema type is `CancelledNotification`.

Three members make up the message, and all are required: `jsonrpc` set to `"2.0"`, `method` set to `"notifications/cancelled"`, and `params` of type `CancelledNotificationParams`.

```json
{
  "jsonrpc": "2.0",
  "method": "notifications/cancelled",
  "params": {
    "requestId": "123",
    "reason": "User requested cancellation"
  }
}
```

The `requestId` names the request being cancelled and MUST correspond to the ID of a request the client previously issued. The `reason` is optional and MAY be logged or presented to the user.

The message means that the result will go unused. Any processing associated with the request therefore SHOULD cease.

Timing is not guaranteed. The targeted request SHOULD still be in flight, yet communication latency always leaves open the possibility that the notification MAY arrive after the request has already finished.

Servers send this notification in one case only. On the stdio transport, a server uses `notifications/cancelled` to terminate a `subscriptions/listen` stream, and the notification references the ID of the `subscriptions/listen` request that opened that stream. A server MUST NOT use it to cancel any other request.